A founder choosing a name for a cycling app wants to check the brand, check the web address and compare the name with a rival's mark. Her attorney, meanwhile, wants a closer analysis of existing files. They look for a Claude plugin whose tools cover both sets of work.

GleanMark, which gives Claude live access to the U.S. trademark record, lists these among its tools:

```
analyze_portfolio_risk
analyze_prosecution_history
analyze_ttab_proceeding
check_brand_availability
check_domain_availability
compare_marks
```

The founder's three tasks match the names `check_brand_availability`, `check_domain_availability` and `compare_marks`. The attorney's work matches the three names that begin with `analyze_`, which concern portfolio risk, prosecution history and TTAB (Trademark Trial and Appeal Board) proceedings. According to GleanMark's listing, prosecution history analysis and TTAB proceeding analysis save their results to the user's GleanMark account so they can be reopened. The other four tools here only read.